**Managed Agents MCP server: what stayed the same after the move**

The Managed Agents MCP server, an example for Anthropic's Claude Managed Agents, has nine tools and two transports: a stdio server and an HTTP server. After the example moved from anthropics/claude-cookbooks to anthropics/claude-quickstarts, the tools and both transports work the same way as before. Five setup details did change: the directory name, the bearer token variable, the HTTP server's default bind address, the new `ALLOWED_AGENT_IDS` variable, and the way the environment is defined and created.